**Acknowledge Work with curl on the Claude API**

Acknowledge Work, the beta endpoint that moves a self-hosted work item from `queued` to `starting`, is called directly on the Claude API as a POST with no body:

```bash
curl https://api.anthropic.com/v1/environments/$ENVIRONMENT_ID/work/$WORK_ID/ack \
    -X POST \
    -H 'Content-Length: 0' \
    -H 'anthropic-version: 2026-10-21' \
    -H 'anthropic-beta: managed-agents-2026-04-01' \
    -H "Authorization: Bearer $ANTHROPIC_API_KEY"
```

The API key travels as a bearer token. Sending this request by hand is optional, as the pre-built environment worker in the SDKs and CLI issues it automatically.